**SNOMED CT Terminology (Claude connector)**

SNOMED CT Terminology is a connector listed on the Claude marketplace. It gives Claude direct access to SNOMED CT, a clinical terminology used in electronic health records, through SNOMED International's terminology server. With the connector added, Claude can search, validate and expand SNOMED CT concepts. The marketplace tagline reads: "Search, validate, and expand SNOMED CT concepts, directly from SNOMED International".